In a dictation-cleanup app for journalists, the developer wrote her own code to pick text out of streamed events, print it, and glue the pieces into a finished record for the archive. She would like to stop maintaining it.

The Anthropic TypeScript SDK has a streaming helper, `client.messages.stream(...)`, that does both jobs through event handlers and accumulation. A handler registered with `.on("text", ...)` receives text as it arrives, and `finalMessage()` returns the complete message:

```typescript
const client = new Anthropic();

const stream = client.messages
  .stream({
    model: "claude-opus-5-6",
    max_tokens: 1024,
    messages: [{ role: "user", content: "Tidy this: um so the mayor said no" }]
  })
  .on("text", (text) => {
    console.log(text);
  });

const message = await stream.finalMessage();
```

The `await` belongs on `stream.finalMessage()`. The resulting `message` is what the app saves to its archive.